The civil element chart is Mode 2 of the `/claim-chart` skill in Anthropic's claude-for-legal repository, selected with the `--civil` flag. It maps the elements of a cause of action, or of an affirmative defense, against the evidence. Two outputs matter most in this mode: a chart that says what evidence goes with what element, and a gap list that tells the attorney what is missing.